# How to route to an HTTPS MCP server through an MCP tunnel

In the Claude Enterprise MCP tunnel stack, `mcp-proxy` connects to the MCP servers named in its `routes` field. These steps add a route that uses `https://` and give the proxy a way to verify it. The fields belong to `mcp-proxy`, not to a forward proxy.

**1. Find the configuration.** Helm installs keep the fields under `gateway.config` in `values.yaml`. Docker Compose installs keep them in `config/mcp-proxy.yaml`.

**2. Add the route.** Each entry pairs a route name with `scheme://host:port`. Leave off any path. `routes` is the one required field and has no default.

**3. Choose a source of trust.** An `https://` route needs one of these two settings:

- `upstream.tls.include_system_cas: true` trusts public CAs and any CA that you added to the image. It is `false` unless you set it.
- `upstream.tls.ca_file` points at a CA bundle. It has no default value.

**4. Mount the bundle if you chose `ca_file`.** The file must be in the proxy's container. With Helm, use `gateway.extraVolumes` and `gateway.extraVolumeMounts`. With Docker Compose, add a read-only bind mount on the `mcp-proxy` service.

In this Helm example, the route name, host and bundle path are placeholders:

```yaml
gateway:
  config:
    routes:
      crm: https://crm.example.internal:8443
    upstream:
      tls:
        ca_file: /etc/ca/internal-ca.pem
    log_level: debug
```

The example also sets `log_level`, which is `info` by default and accepts `debug`, `info`, `warn` or `error`.

**5. Check the spelling of every key, then apply the change.** A single unrecognized key, such as `cafile` typed for `ca_file`, keeps `mcp-proxy` from starting.